**Q: Do I need a separate stream per workflow thread just to know when each one starts and stops?**

**A:** No. In Claude Managed Agents (beta), the lifecycle events of a dynamic workflow run's threads are cross-posted to the primary thread, as for any child thread. That covers `session.thread_created` and the `session.thread_status_*` events. Their thread webhooks are sent too.

Message events are not cross-posted, so stream or read an individual thread when you want its messages.

Cross-posting has one consequence for your handler: status events from run threads arrive alongside the primary thread's own. Check `session_thread_id` on each one to see which thread it describes, or you may mistake a run thread's status change for the primary thread's.